Task budgets reach developers by one route on every platform that has them: the Messages API, with Beta status. The feature gives Claude an advisory token total for an agentic loop. It is offered on:

- Claude API
- Claude Platform on AWS
- Claude Models on Google Cloud (Anthropic managed)
- Claude Models on Google Cloud (Google managed)
- Microsoft Foundry (hosted on Anthropic)
- Microsoft Foundry (hosted on Azure)

The supported models vary among these platforms, and the required beta header is `task-budgets-2026-03-13`.